On his wide office monitor, Tomás sees his Claude Code mod's checklist running down the side of the conversation. In a narrow window on his laptop, the same checklist appears in a frame above where he types, and he suspects a bug in his code.

Both layouts are normal for a pane, the region that a mod (a Claude Code plugin with hooks) opens with `$.ui.open`. In a wide fullscreen terminal, a pane is a sidebar beside the transcript. Otherwise it's a framed region above the prompt.

When several panes are open, each one gets a tab that shows its title. To make his checklist easy to find among them, Tomás passes a `title` in his JavaScript:

```javascript
await $.ui.open({ id: 'checklist', title: 'Release checklist' })
```

With a second pane open, his tab reads `Release checklist`.